A monitoring officer at a health charity reads clinic totals at the end of each month and files them away. She suspects that slow changes are slipping past her, since every review looks at a single month. The International Rescue Committee (IRC) faced the same limit. According to Anthropic's customer story on the IRC, multi-month trend analysis, meaning the comparison of figures across several months, used to be impossible when data was reviewed one month at a time. It became possible with the dashboard that the IRC built using Claude Enterprise and piloted in Burkina Faso. The dashboard is a single HTML file that works offline. Staff drag and drop a facility's Excel file of aggregate data into it, with no connectivity or coding needed, and see the team's core health indicators visualized.